**An MCP server sometimes asks me questions in the middle of a tool call. Can Claude Code hooks see that exchange?**

I'd like a script to run when the question arrives and again once I've answered.

**Answer:** Both moments have a hook event. A request like that is called an elicitation: the MCP server asks for user input while a tool call is in progress. `Elicitation` fires when the server makes the request. `ElicitationResult` fires after you respond, and its timing is precise: your response has not yet been sent back to the server at that point. Add both names as keys in the `hooks` object of your Claude Code settings file to cover the question and the answer.